A litigation paralegal spends most of the week inside her firm's eDiscovery platform, where the electronic documents for a case are searched and reviewed. She has started using Claude and wonders whether it can work with that platform directly.

Her firm uses Epiq Discover, and the Claude marketplace has a listing for it at claude.com/marketplace/plugins/epiq-discover. The listing is also called Epiq Discover and describes itself as "Tools for the Epiq Discover eDiscovery platform." It carries an "Add to Claude" link, which opens in a new tab and is how she would bring the tools into Claude. The listed tools include `list_projects`, `browse_files`, `get_document` and `generate_report`. Each call runs as the authenticated user, so the results she gets are scoped to her own permissions.